**`claude_code_self_hosted_runner_sessions_failed_total`**

This Prometheus counter comes from the runner in a Claude Code self-hosted environment, a public beta feature on Team and Enterprise plans. The runner executes each cloud session in a child process, and the counter goes up when that child exits on its own with a non-zero code. The cause can be a crash or a setup failure that occurs after spawn. Problems that happen before the child spawns are not included: a checkout hook failure, git preparation or a token issue shows up only in `session_init_errors_total`.